Since Tuesday, a fantasy-football assistant has insisted that a user's league awards no points for receptions. The agent keeps long-term notes between chats, and the developer suspects that Tuesday's conversation overwrote one of them.

With Claude Managed Agents (beta), check the memory store in the Claude Console session viewer. As a Developer or Admin, open Tuesday's session from `platform.claude.com/sessions`, then select the **Resources** tab in the Inspector side panel. For each mounted memory store, it shows the memories inside and the changes that this session made to them, so an altered scoring note can be traced to that run.

The tab covers more than memory. It shows mounted files, repositories, and memory stores at their container paths. It also lists the files that the agent wrote to `/mnt/session/outputs` and the skills attached to the session's agents.